**If our Claude apps gateway is down, Claude Code just starts anyway and falls back to something else, doesn't it?**

It doesn't start. When the gateway is unreachable, a Claude Code session that is signed in to it exits at startup with an error. The Claude apps gateway is the self-hosted service between developers' Claude Code clients and your model provider, and this startup behavior applies to sessions signed in through `/login`. If signed-in developers report that Claude Code quits with an error on launch, check whether their machines can reach the gateway.